An operations lead at a retailer had no trouble with an AI assistant that worked only for her, since it used her own login. Now she wants an agent that serves the whole department, and it is unclear whose login it should use.

Anthropic's December 8, 2026 announcement of Workload Authorization Grant (WAG) describes this gap. Authorization today, it says, often assumes a person is behind every request. That assumption works when an agent acts for one person and can use that person's sign-in. It breaks down when agents work on behalf of teams and organizations, where they often rely on a shared API key or a service account. WAG, an open standard built on OAuth, responds by giving each agent its own short-lived credential from its platform, such as Claude Tag or Claude Managed Agents.